**Q: I spent two days on latency experiments for our Claude API pipeline and nothing clearly won. I feel I need to recommend *something*. How do I spin this?**

Don't spin it, since a latency test is allowed to end without a winner. Two outcomes cover your situation, and both count as results.

If the gap between the current setup and a change sits inside the noise, meaning it's no bigger than the ordinary variation in the timings, report it as "can't tell". That's more accurate than picking whichever side happened to come out ahead. If your overall finding is that nothing you tried is worth adopting, report "no changes recommended". `/claude-api latency-optimize` follows the same rule and gives these verdicts when the measurements call for them.